Claude for Work is used daily by Anthropic's account executives for account management. They maintain project-based customer knowledge bases that hold all meeting notes, preparation documents and relevant research. Anthropic says that executive briefing documents, which previously took six hours to prepare, now take one hour with Claude's assistance.